Fewer than 80 characters per line is the default measure for text, with an allowance for serif typefaces to have slightly longer lines. Body text set in a serif face should also receive a little more line-height (the vertical spacing from line to line) than sans-serif text. These typographic defaults are among the design principles of the frontend-design skill in anthropics/claude-plugins-official on GitHub.